Governance mattered as much as performance when Smartsheet decided to deploy AI company-wide. Chief Information & Security Officer Ravi Soin said the question wasn't just which model performed best but "whether we could govern it the way we govern everything else." By his account, Claude took on the controls Smartsheet already had, namely auditability, data residency and access policy as code, which let the company back the rollout. It inherited them because Smartsheet routes Claude through Amazon Bedrock.